**Agents and Hooks in the Glean Plugin for Claude**

Six agents come with the Glean plugin for Claude: activity-analyzer, codebase-navigator, doc-reader, enterprise-searcher, meeting-analyzer and people-finder. One way to remember them is to sort them into those that mainly locate something and those that mainly draw content out of material.

Three agents locate. The enterprise-searcher agent seeks relevant information on a topic by searching enterprise knowledge held in documents, Slack, email and other sources. The codebase-navigator agent uses Glean code search to navigate internal code repositories, where it finds implementations, works out patterns and traces dependencies across systems. The people-finder agent applies employee search and activity signals to find people by role, expertise, activity or organizational relationship.

The other three extract. Enterprise documents are the input for doc-reader, which reads and analyzes them to produce key information, requirements or structured summaries. Meeting transcripts go to meeting-analyzer, which searches and analyzes them for decisions, action items and key discussion points. User activity data is the material for activity-analyzer, which sorts it by priority, identifies patterns in it and extracts accomplishments.

Activity matters to two of the agents in different ways. For people-finder it is a means of finding a person, while for activity-analyzer it is the thing being analyzed.

Alongside the agents, the plugin has two hooks, which are components defined by when they run. SessionStart runs at the start of a session. PreToolUse runs ahead of a tool call.